An agent built with Managed Agents on the Claude API can get faster output from two Opus models. Claude Opus 5.5 has the option as an available feature, and Claude Opus 5 has it as a research preview. The option is fast mode, set through `speed: "fast"` in the agent's model object. Support in the Messages API doesn't carry over automatically: Claude Mythos 5.2 and Claude Fable 5.2 have fast mode there, yet neither is listed for Managed Agents.